**Briefing: the top three projects of the Built with Opus 4.7 hackathon**

On June 15, 2026, Anthropic published interviews with the winners of Built with Opus 4.7, a virtual Claude Code hackathon. The winning projects tackled six areas: medical training, electronics repair, computer science education, interactive play, home repair and factory maintenance. The event is separate from Claude Build Day, a later hackathon that Anthropic hosted in San Francisco the week before the interviews appeared, where builders got together to work with Claude Opus 4.8.

**First place: Medkit.** Bedirhan Keskin, a physician-turned-software engineer based in Istanbul, used Claude Managed Agents to build a learning tool for medical residents or junior doctors. It simulates real-life patient encounters in a gamified medical clinic.

**Second place: Wrench Board.** Alexis Chapellier of Reignier-Ésery, France, spent years fixing electronics and then created RepairMind, an AI-powered management platform for repair shops. His entry helps independent technicians figure out complex repairs.

**Third place: Maieutic.** Paula Vásquez-Henríquez teaches computer science at Universidad del Desarrollo in Concepción, Chile, and was working on a PhD in Artificial Intelligence that researches student–AI interaction patterns. She said that over the previous two years she had seen more students pass tests without understanding their own code. In her account, autocomplete delivers working code before a student has finished forming the question, so the metacognitive loop, which she calls "the thinking-about-your-thinking that actually creates a programmer," never closes. Her conclusion about such students was, "They graduate able to generate code but not reason about it."

All three builders drew on a field they already worked in: medicine, electronics repair and teaching.